Partial updates, in the Zoom plugin's rest-api skill, are PATCH requests to a Zoom meeting whose body holds only the fields being changed. The skill puts it this way: "You only need to include fields you want to change". Its `updateMeeting` helper, which sends the PATCH request, can be called with a single field:

```javascript
// Only update topic
await updateMeeting(accessToken, meetingId, {
  topic: 'New Topic'
});
```

A body made of just a `settings` object works the same way.